A 200 from Delete project confirms that the project is gone, not that all related content is. For a project in claude.ai's new projects experience, the Compliance API call (Claude Enterprise only) leaves two groups:

- **Can remain:** some remote sessions, sessions from before an upgrade from a classic project, some scheduled tasks, files that users uploaded, and some chats.
- **Do remain:** artifacts that sessions published, and files that sessions left on users' computers or self-hosted runners.